typescript-lsp is a plugin for Claude Code that lives in the `plugins` folder of Anthropic's `claude-plugins-official` repository on GitHub, the folder that holds plugins developed and maintained by Anthropic. Its README describes it as a TypeScript/JavaScript language server for Claude Code. The plugin provides code intelligence features, and the README names three examples: go-to-definition, find references, and error checking.